**Our MCP server is at `mcp.example.com`, but OAuth tokens come from `auth.example.com`. In self-hosted Claude Managed Agents, is allowing the first host enough?**

No, list both. The self-hosted server has to reach the OAuth token endpoint to refresh the access token held in the `mcp_oauth` vault credential, and that endpoint's exact hostname must appear in `mcp.allowed_hostnames` in the settings file:

```yaml
mcp:
  allowed_hostnames:
    - mcp.example.com
    - auth.example.com
```

Apply the change after editing. If the token endpoint's hostname is left out, the server can't refresh the token, and the agent loses access to the Model Context Protocol (MCP) server when the current access token expires.